EFS coverage, meaning the reach of Anthropic's beta Enterprise Frontier Safeguards, extends to Messages API requests in a workspace configured for it. Anthropic doesn't retain the prompts and responses of those requests, whichever Claude model receives them. The boundary is data that Claude Platform features store for their own use, which EFS doesn't cover even when the feature is used within a Messages API request. Examples are code execution containers, Files API uploads, Batch API results and Claude Managed Agents sessions.